A sales operations team wants a dashboard showing what its Linux note-taking bot is doing on Zoom at any moment: idle, dialing in, inside the call, or stuck because the organizer has not arrived. Gareth, their developer, needs the list of states to display.

In the Zoom Meeting SDK for Linux, `GetMeetingStatus()` on `IMeetingService` returns a `MeetingStatus`. The Linux reference in the partner-built Zoom plugin (anthropics/knowledge-work-plugins) includes these values:

- `MEETING_STATUS_IDLE`: no meeting
- `MEETING_STATUS_CONNECTING`: connecting
- `MEETING_STATUS_INMEETING`: in meeting
- `MEETING_STATUS_RECONNECTING`: reconnecting
- `MEETING_STATUS_FAILED`: failed
- `MEETING_STATUS_ENDED`: meeting ended
- `MEETING_STATUS_WAITINGFORHOST`: waiting for host

```cpp
MeetingStatus status = m_pMeetingService->GetMeetingStatus();
```

Gareth maps each constant to a dashboard label. The late-organizer case is `MEETING_STATUS_WAITINGFORHOST`, which is a separate value from `MEETING_STATUS_FAILED`, and a finished call shows as `MEETING_STATUS_ENDED`.